**Q: I'm porting an agent from the Python Claude Agent SDK to the TypeScript one. Does the `env` option work identically in both?**

No, and the difference can break a port. In both languages, `env` sets environment variables for the Claude Code process (the subprocess) that runs your session, but the two SDKs treat the inherited environment differently:

- **Python**: the SDK merges your values over the inherited environment. Where a name appears in both, your value wins.
- **TypeScript**: `env` replaces the subprocess environment, so only what you pass is there.

A Python `env` holding one variable therefore keeps everything else, while the same object in TypeScript drops it unless you spread `process.env` in. If you leave `env` unset, the subprocess inherits your environment in either language.